**Q: I'm on a recent Claude Code, so tool inputs should stream by default, right? Since we pointed `ANTHROPIC_BASE_URL` at our company gateway, long file writes seem to stall.**

The on-by-default behavior doesn't extend to your setup. Fine-grained tool streaming, which delivers tool inputs while Claude is generating them, starts out disabled whenever an `ANTHROPIC_*BASE_URL` variable points at a gateway or proxy. Without it, long file writes can look stuck. To enable it behind your gateway, set `CLAUDE_CODE_ENABLE_FINE_GRAINED_TOOL_STREAMING` to `1`:

```bash
export CLAUDE_CODE_ENABLE_FINE_GRAINED_TOOL_STREAMING=1
claude
```

The change applies to new conversations, so start a fresh one to see the effect.